A 400 error after adding a cache breakpoint to a turn-scoped reminder is expected Claude API behavior. Reminders that clear after one turn are ineligible for prompt caching, so mark the user turn just before them. The rule applies to `role: "system"` messages with `clear_at: "next_user_message"`, which reject `cache_control`. That field comes with the beta `mid-conversation-system-clear-at-2026-08-21`, wherever mid-conversation system messages are supported.

```json
"messages": [
  {"role": "user", "content": [
    {"type": "text", "text": "Review the next file.", "cache_control": {"type": "ephemeral"}}
  ]},
  {"role": "system", "content": "List only new issues.", "clear_at": "next_user_message"}
]
```